**Adding memory stores to a self-hosted Claude Managed Agents sandbox. Which credential?**

Use the per-session `secret` carried on the work item that your worker claimed. In C# and Go the field is spelled `Secret`. Memory stores, which Anthropic hosts, can be accessed from a self-hosted sandbox only with this credential.

The environment service key (`ANTHROPIC_ENVIRONMENT_KEY`) won't work here. It authorizes polling the work queue and submitting results to sessions in Managed Agents (beta), but the memory store endpoints reject it.

So your setup has to forward the work item's `secret` into the sandbox serving that session, and into no other sandbox. Never write it to a log, an image or a shared volume.